**The `batch_tool` schema in Python**

`batch_tool` is the name of the tool schema that lets Claude request multiple other tools in one call, as shown in the Claude Academy course "Claude with Google Cloud's Vertex AI". Its description is "Invoke multiple other tool calls simultaneously". The input has one property, an `invocations` array, and each item carries a `name` string and an `arguments` object.

```python
batch_tool_schema = {
    "name": "batch_tool",
    "description": "Invoke multiple other tool calls simultaneously",
    "input_schema": {
        "type": "object",
        "properties": {
            "invocations": {
                "type": "array",
                "description": "The tool calls to invoke",
                "items": {
                    "type": "object",
                    "properties": {
                        "name": {
                            "type": "string",
                            "description": "The name of the tool to invoke"
                        },
                        "arguments": {
                            "type": "object",
                            "description": "The arguments to pass to the tool"
                        }
                    }
                }
            }
        }
    }
}
```